**We're a Claude Enterprise (claude.ai) organization. How do we authenticate to the Admin API, and how much of it applies to us?**

Authenticate with an Enterprise Admin API key, which you create in claude.ai. It takes the place of the Console Admin API key that Claude Console organizations use.

From the core set of Admin API resources, three apply to Enterprise organizations: members, invites, and organization info (`/v1/organizations/me`). The other core endpoints, such as workspace members, API keys, and service accounts, don't apply to you.

For usage and cost tracking, you can call the Usage and Cost Analytics API. It's in beta and takes a key with the `read:analytics` scope. Enterprise organizations also get endpoints of their own, including groups and the Spend Limits API.